**Q: I started configuring SSO for Claude and ended up in something called WorkOS. Did I click the wrong thing?**

No, that's expected. Anthropic uses WorkOS as its provider for domain verification and single sign-on setup, so configuring SSO and provisioning features for a Claude Team plan, Enterprise plan or Claude Console organization takes you through a WorkOS setup flow. To find your Identity Provider (the login service your company uses, such as Okta or Google Workspace), look it up in the WorkOS Integration documentation at workos.com/docs/integrations. More detail on WorkOS as a provider is in Anthropic's Subprocessor List at trust.anthropic.com/subprocessors.